A translation agency's quoting tool reads client emails and returns language pair, word count and deadline as fields. The company buys its cloud services through Microsoft, and the developer wants to try a different Claude model without losing schema-shaped replies.

Structured outputs, which make Claude's responses follow a schema, are available on every Claude model through the Messages API, so changing models keeps the feature. Microsoft Foundry offers it, as do the Claude API, Claude Platform on AWS, Amazon Bedrock, Amazon Bedrock (bedrock-runtime), and Claude Models on Google Cloud in both the Anthropic managed and Google managed versions.

Managed Agents is the exception: structured outputs are not available there. The quoting step should stay a Messages API request with its schema in `output_config.format`. Claude 5.5 and earlier models have their own structured outputs guidance, worth reading before picking one of them.